**`always_ask` for new agents**

`always_ask` is the permission policy under which each tool call waits for approval. In the Claude Managed Agents beta on Amazon Bedrock, it is the one to choose when a person must approve a toolset's calls, and it is written as:

```json
{"type": "always_ask"}
```

A new agent receives it in the request that creates the agent. Put it on the toolset's `default_config.permission_policy` (Java, PHP: `defaultConfig.permissionPolicy`; C#, Go: `DefaultConfig.PermissionPolicy`), and repeat it on every per-tool `configs` entry (C#, Go: `Configs`) that names another policy, since an entry's policy overrides its toolset's.